Managed settings in Claude Code let admins pin a default permission mode for their organization, and they determined how Anthropic's August 7, 2026 announcement applied to some Team plan users. The announcement made auto mode, where a classifier checks tool calls instead of prompting the user, the default for Pro, Max, Ultra, and Team plans. Anthropic stated that if a user's Team admin had set a default in managed settings, nothing changed for that user.